**Choosing a UI framework for the Zoom Video SDK for Windows**

A .NET app reaches the C++ Zoom Video SDK for Windows through a C++/CLI wrapper, according to the Zoom plugin's `video-sdk/windows` skill in anthropics/knowledge-work-plugins. With WinForms, the wrapper is combined with the Raw Data Pipe. With WPF, it is combined with BitmapSource conversion. For the best performance, the skill points to the remaining option, which calls the SDK directly and renders through the Canvas API: Win32 native.